An NDA review written by Claude needs a lawyer's evaluation before it goes to anyone else. Quotations come first: match their text and section numbers to the draft. Next are the points marked "no clause found," which call for a manual search of the agreement. Last, set the findings beside the redline you produced in that negotiation, and request any fixes in the chat that produced the review. Anthropic's AI Fluency course calls this kind of evaluation discernment.